**The life of one review case in an EFS bucket**

Follow a single case through an Amazon S3 bucket that a customer holds for Enterprise Frontier Safeguards (EFS) on Claude Platform.

**Arrival.** Anthropic writes the case through the review IAM role, which can also read and list cases and write summaries and notices. The clock set by the Terraform variable `review_expiry_days` starts when a file is written or replaced. Its default is 2555 days, about 7 years, and it accepts 1 to 9999.

**Response.** One of your users uploads an answer, which takes `s3:PutObject` on `review-responses/*` and both `kms:GenerateDataKey` and `kms:Decrypt` on the bucket's key. The upload must use the bucket's default encryption, or Anthropic cannot read it. The review role reads and lists responses but cannot write, alter or delete them, and it cannot open a transcript.

**Summary.** This file has a shorter life. It expires after the smaller of `review_expiry_days` and `transcripts_expiry_days`, whose default and maximum are both 28. With both defaults, a summary expires after 28 days.

**Expiry.** Any object whose name starts with `review-` expires, finished review or not. Ask Anthropic how long you have to respond to a case, and set `review_expiry_days` at least 8 days above that. Lowering it later applies to existing files, so it can expire older ones and remove earlier versions.

**Afterlife.** A file that is expired, replaced or deleted stays as a noncurrent version for the same number of days again, or 3 at most for a summary. Deleting all its versions removes it immediately. On Anthropic's side, only a session with source identity `anthropic-efs-review-removal` can delete, and it reaches only cases, summaries and notices.